The `<planning>` block is what Claude writes before each self-planned test case in the Claude Cookbook recipe "Generate synthetic test data for your prompt template". It summarizes the goal of the prompt template. For every variable, it then considers who would supply the value in production and which length, format and tone are realistic. In the recipe's sample run, with the model set to `claude-sonnet-5-5` and an Acme Corporation support bot template, the plan described `DOCUMENTS` as several hundred words of company-supplied policy text and `QUESTION` as a casual customer message of one to a few sentences.